Auto mode in Claude Code, intended for long-running tasks, was expanded to more users on May 28, 2026. Two other Claude Code changes shipped that day. Max plan users began defaulting to fast mode on Claude Opus 4.8. Workflows also appeared, as a research preview, and let a developer define multistep agentic plans and run them.